The "Cache hits and refreshes" rate prices a read of a prompt prefix from Claude's prompt cache, in USD per million tokens. It varies by model:

- Claude Fable 5.2 and Mythos 5.2: $0.20
- Claude Fable 5.1 and Mythos 5.1: $0.25
- Claude Fable 5 and Mythos 5: $1
- Claude Opus 5.6 and 5.5: $0.20
- Claude Opus 5, 4.8, 4.7, 4.6 and 4.5: $0.50
- Claude Opus 4.1 and 4 (retired): $1.50
- Claude Sonnet 5.6 and 5.5: $0.10
- Claude Sonnet 5: $0.20
- Claude Sonnet 4.6, plus the retired 4.5 and 4: $0.30